**Lab exercise: outline a DOCX-processing Agent Skill**

*Task.* Draft the body of `SKILL.md`, the main instruction file of an Agent Skill, for work on DOCX documents. Users will ask Claude to create documents, make small edits and, now and then, produce tracked changes. You have notes on docx-js, on tracked changes and on OOXML details. Assume that the OOXML notes run well past 100 lines.

*Solution.* Anthropic's DOCX Processing example sorts this material by task:

```markdown
# DOCX Processing

## Creating documents

Use docx-js for new documents. See [DOCX-JS.md](DOCX-JS.md).

## Editing documents

For simple edits, modify the XML directly.

**For tracked changes**: See [REDLINING.md](REDLINING.md)
**For OOXML details**: See [OOXML.md](OOXML.md)
```

*Grading points.*

1. Creation and editing have separate headings. New documents go through docx-js, while simple edits are direct changes to the XML.
2. Advanced editing material sits behind labels that begin with "For". This is the conditional details pattern: basic content is visible, and Claude reads `REDLINING.md` or `OOXML.md` only when the user needs that feature.
3. Because the OOXML notes exceed 100 lines, `OOXML.md` has to open with a table of contents. Claude may preview a file with a partial read, and a contents list at the top still reveals everything that the file covers. Claude can then read the whole file or jump to one section.

*Hint for point 3.* Follow Anthropic's sample contents list for an API reference file, which spells out in parentheses what the broad entries include:

```markdown
## Contents
- Authentication and setup
- Core methods (create, read, update, delete)
- Advanced features (batch operations, webhooks)
- Error handling patterns
- Code examples
```